**Estimating the work: how much code does each summarizing approach take?**

*I'm sizing tickets for sprint planning. We need long Claude API conversations condensed, and I want to know what an engineer would have to build for each route.*

From least to most code:

1. **Compaction at a token threshold (beta)** takes one parameter on your ordinary requests. The API compacts when input tokens reach the trigger you set.
2. **Compaction on demand (beta)** takes a compaction loop, which requests the summary and swaps it into the conversation.
3. **Your own summarizer** takes three pieces: the summarization call, its prompt, and the history rewrite.

In the first two, Claude writes the summary on the server, so neither ticket includes summarization code. The smallest ticket isn't the default advice, though: compaction on demand is recommended wherever it is available.